`ZoomVideoSDKVideoStatus` is a struct in the Zoom Video SDK for Windows that describes a user's video state with two booleans. The API reference in the partner-built Zoom plugin (GitHub repository anthropics/knowledge-work-plugins) defines it this way:

```cpp
struct ZoomVideoSDKVideoStatus {
    bool isOn;      // true = video is transmitting
    bool hasSource; // true = camera is available
};
```

The reference attaches a rule to each state. When `isOn == true`, subscribing to the user's video is safe. When `isOn == false`, the app should unsubscribe or skip that user. A value of `hasSource == false` means the user has no camera.